**Getting basic functionality from a Zoom Video SDK delegate on Windows**

For basic functionality in a Windows app on the Zoom Video SDK, session, user, video and audio events are the ones to concentrate on. The remaining `IZoomVideoSDKDelegate` methods cannot be skipped, because all 80+ must be implemented, even if empty. The recommended route is to copy a ready-made template class that declares `class MyDelegate : public IZoomVideoSDKDelegate` and implement every method in it. Both the template and this advice come from the Zoom plugin's Delegate Methods Reference in `anthropics/knowledge-work-plugins`.